A first-year biology teacher tends to give away the answer when he shows the class something puzzling at the start of a lesson. He wants notes for himself kept apart from what students see. The science mapping of the `k12-lesson-plan-creation` skill, in Anthropic's anthropics/k12-teacher-skills repository, stores the anchoring phenomenon, the observable event the lesson is built around, in `shared.anchor_task` of the lesson's `lesson.json` file. The object has two fields:

```
{teacher: <how to present it without explaining it>, student: <what students observe/do>}
```

The `teacher` field tells him how to present the phenomenon without explaining it, which is the help he needs. The `student` field describes what students observe or do.